A plant scheduler facing a significant exception in the morning report receives a draft rather than a changed schedule. The draft names one specific reschedule or changeover move and traces its consequences: the work it displaces, the work that still misses its date, and which things were checked and which were not. Applying the move is never part of `daily-production-report`, the skill in Anthropic's Claude for Manufacturing plugin that writes these proposals.